**Starting a cloud job by clock, by code or by pull request**

A release engineer named Priya wants Claude to check her repository each time her deploy script finishes, and she assumes that anything running unattended in the cloud has to follow a clock.

Claude Code cloud scheduled tasks (research preview, formerly called routines) do not need a schedule despite their name. One can fire on three kinds of trigger: a cron schedule, such as every morning at 9am; an HTTP POST to the task's API endpoint; or a GitHub event, such as a new pull request. For Priya the HTTP POST fits, because her own code can kick the run off.

Her teammate asks for a check every ten minutes on a timer. That one does not fit: a recurring schedule runs at most hourly, so a cloud scheduled task is not the tool for anything more frequent.